A contractor reuses one reporting script for two clients. For the first it lists token usage per workspace, and for the second the workspace column stays blank. The difference comes from the organization type. In the Claude API's Get Token Usage By Dimension endpoint (`GET /v1/organizations/analytics/usage`), `group.workspace_id` is populated only when `workspace_id` is in `group_by[]`. It then gives the tagged ID of the workspace the usage occurred in, such as `wrkspc_01AbCdEfGhJkLmNpQrStUvWx`, and this includes a Claude Platform organization's default workspace. A Claude Enterprise organization has only its default workspace, and usage there has a null `workspace_id`. His second client is on Claude Enterprise, so the script should treat null as that single workspace.

The endpoint is in beta and not available to organizations with HIPAA readiness enabled. It takes an API key with the `read:analytics` scope or an Admin API key.